**New to this. I assumed the Zoom Meeting SDK for Android only handles joining meetings plus audio and video. Is that all the Zoom plugin for Claude flags?**

No, it flags more than that. The Zoom plugin, a partner-built Claude plugin in Anthropic's knowledge-work-plugins repository, has an Android Reference Map that names five notable API surface areas of the Zoom Meeting SDK for Android. The first two are close to what you describe: meeting lifecycle and service controllers, and audio/video/share controllers. According to the map, three more areas are also notable. These are the breakout room and webinar interfaces, the AI Companion / smart summary interfaces, and the raw data helpers and delegates.